**What do I get back from `list_sessions()` in the Python Agent SDK? Strings, dicts, something else?**

You get a list of `SDKSessionInfo` objects, each describing a past session. Three properties of this `claude_agent_sdk` type always carry a value: `session_id` (`str`), `summary` (`str`) and `last_modified` (`int`). The other seven can be `None`:

- `file_size` (`int | None`)
- `custom_title` (`str | None`)
- `first_prompt` (`str | None`)
- `git_branch` (`str | None`)
- `cwd` (`str | None`)
- `tag` (`str | None`)
- `created_at` (`int | None`)

Check the optional ones before you use them:

```python
from claude_agent_sdk import list_sessions

for session in list_sessions(limit=5):
    branch = session.git_branch or "unknown branch"
    print(session.session_id, session.summary, branch)
```